**Q: Building an enum for Claude's stop reasons. Full list, and where does the field sit?**

The Claude Messages API has nine values for `stop_reason`, the field that says why generation ended:

- `end_turn`
- `max_tokens`
- `stop_sequence`
- `tool_use`
- `pause_turn`
- `refusal`
- `model_context_window_exceeded`
- `server_timeout` (beta)
- `schema_enforcement_failed`

It sits at the top level of the response object, not inside `content` or `usage`. Its neighbors are `stop_sequence` and `stop_details`, which are both null in this naturally completed response:

```json
{
  "id": "msg_01234",
  "type": "message",
  "role": "assistant",
  "content": [{"type": "text", "text": "Here's the answer to your question..."}],
  "stop_reason": "end_turn",
  "stop_sequence": null,
  "stop_details": null,
  "usage": {"input_tokens": 100, "output_tokens": 50}
}
```

Note that `stop_sequence` is both one of the nine values and the name of a separate field.